Updating a dataset with this month's rows, or fixing a typo in a filename, cannot happen in place once the file is stored with Anthropic for Claude API use. To change the content, upload a fresh copy, switch your requests to the new `file_id`, and remove the previous file with `DELETE /v1/files/{file_id}`. The rule behind this workflow belongs to the file lifecycle of the Claude Files API: uploaded files can be neither modified nor renamed.